**Carrying tool options over to the browser toolset**

When adding browsing to a Messages API request, a developer might attach options out of habit. Five of them get the request rejected with `invalid_request_error` before Claude runs: giving the entry a `name`, setting `strict: true`, supplying `input_examples`, listing a code execution caller in `allowed_callers`, and putting `defer_loading` directly on the entry. The last one is accepted elsewhere, inside a member's value in `configs`. The reason for all five rejections is that the browser use tool's `browser_toolset_20260801` entry is a client toolset, and client toolsets on the Claude API don't support those options.